A script that already holds a member ID such as `user_01AbCdEfGhIjKlMnOpQrSt` can fetch that one Claude Enterprise member directly, without paging through the whole member list. An Enterprise Admin API key scoped with `read:members` is enough for this read. The Admin API handles it at `GET /v1/organizations/users/{user_id}`, and Python SDK code reaches it through the `retrieve` method:

```python
client = anthropic.Anthropic()

user = client.organization.users.retrieve("user_01AbCdEfGhIjKlMnOpQrSt")
print(user.role)
```